**What a mixed effort curve points to**

A mixed curve in a Claude API effort sweep (a comparison of effort settings on the same samples) means that some tasks flipped between settings. Those flipped tasks should be named, because they are the candidates for two further cost levers. One is re-running failures at higher effort, which needs a usable failure signal such as tests, a checker or a validator. The other is varying effort between user turns, with routine turns kept at the lower setting.